**Why does `/claude-api build-eval` steer me away from a custom HTML preview of my test cases?**

In the Claude API skill's build-eval workflow, a single HTML surface is meant for eval case text: the report builder, which produces `report.html`. It holds that role because it escapes, sanitizes and sandboxes the text of each case. Inputs sourced from transcripts, tickets and logs are untrusted, and an ad-hoc page that interpolates them can run a `<script>` from a ticket in the reviewer's browser. That leaves two safe routes for showing cases. You can send them through the report builder and open `report.html`, or you can stay in markdown and review the inputs as a table followed by fenced blocks.